A response can still show up for an MCP request that the client has just cancelled, for instance when the server finished request 123 and replied before the cancellation for 123 arrived. The client SHOULD ignore such a late response. Version 2026-07-28 of the Model Context Protocol (MCP) attributes these race conditions to network latency delaying the `notifications/cancelled` notification, and graceful handling of them is a MUST for both parties.